**Lecture notes: the events path of a Managed Agents session**

Claude Managed Agents (beta) gives each session an events path, `https://api.anthropic.com/v1/sessions/$SESSION_ID/events`. What a raw HTTP request does there depends on its method and suffix. In the commands below, `HEADERS` is a bash array holding `Content-Type: application/json`, `x-api-key`, `anthropic-version: 2026-10-21` and `anthropic-beta: managed-agents-2026-04-01`.

**1. POST writes.** A user message, a custom tool's result and a confirmation for a paused tool call all go to `POST /v1/sessions/$SESSION_ID/events`. The body has a top-level `events` array, and the `type` of each entry says which it is: `user.message`, `user.custom_tool_result` or `user.tool_confirmation`.

**2. GET reads a listing.** This is polling. The listing is paginated, and a `page` query parameter retrieves the next page.

```bash
curl https://api.anthropic.com/v1/sessions/$SESSION_ID/events "${HEADERS[@]}"
curl "https://api.anthropic.com/v1/sessions/$SESSION_ID/events?page=page_abc123" "${HEADERS[@]}"
```

**3. The `/stream` suffix opens a server-sent events (SSE) stream.**

```bash
curl -N https://api.anthropic.com/v1/sessions/$SESSION_ID/events/stream "${HEADERS[@]}"
```

**Payload shapes.** Text travels in the same form in both directions. The client's `user.message` and `user.custom_tool_result`, and the agent's `agent.message`, each hold a `content` array whose blocks look like `{"type": "text", "text": "..."}`. One routine can therefore build or read text for all three. The confirmation event is the exception: `user.tool_confirmation` carries `tool_use_id` and `result` in place of text blocks.

**Point to remember.** Sending and polling use an identical URL and differ by HTTP method, while streaming and polling differ by the `/stream` suffix.